**Fetching pages versus searching the web in Claude for Government**

With default settings in Claude for Government, Claude can fetch web pages in Claude Desktop and Claude Code but cannot search the web. Two different switches in the Integrations category of the **Config** page produce this result. Searching belongs to **Web search**, which starts off. Retrieving pages is controlled by **Web fetch**, which starts on.